**Quick curl to list compliance roles?**

*Got a Compliance API key. Where does it go?*

Anthropic's example for the List Compliance Roles endpoint of the Claude Compliance API sends the key as a Bearer token in the `Authorization` header, together with an `anthropic-version` header set to `2026-10-21`:

```bash
curl https://api.anthropic.com/v1/compliance/organizations/$ORG_UUID/roles \
    -H 'anthropic-version: 2026-10-21' \
    -H "Authorization: Bearer $ANTHROPIC_COMPLIANCE_API_KEY"
```

Before running it, set `ORG_UUID` to your organization's UUID and `ANTHROPIC_COMPLIANCE_API_KEY` to the Compliance API key. The `Authorization` line uses double quotes so that the shell substitutes the variable. With no `limit` query parameter, the call returns at most the default of 500 roles.